**A quick composition chat with one fugue in it**

Most questions in a music notation app are easy, so its Claude Sonnet 5.5 session runs at `low` effort, the level with the shortest thinking. When a user asks for a full fugue analysis, the developer's code swaps the top-level `effort` value for that request. Doing so invalidates the prompt cache.

A per-message effort change, currently in beta, adjusts the level partway through a conversation and keeps the cache. The app adds a change to `high` before the fugue question. Because a change holds for every later turn until another replaces it, the app adds a change back to `low` after Claude answers.

Per-message effort needs adaptive thinking. If the request sends `thinking: {"type": "between_tools"}`, which runs without up-front thinking, a per-message `output_config.effort` that differs from the level in effect returns a 400 error.